**SubagentStop (Claude Code hook event)**

SubagentStop is a Claude Code hook event, meaning a point at which a configured hook executes automatically. The hook-development skill in Anthropic's plugin-dev toolkit says it runs when a subagent considers stopping and is used to ensure that the subagent completed its task. It is similar to the Stop hook, which runs when the main agent considers stopping, but it applies to subagents. The skill lists SubagentStop among the events that support prompt-based hooks, which use LLM-driven decision making instead of a bash command.